**Calling the vault endpoints of Claude Managed Agents over raw HTTP, no SDK. Anything special to send?**

Yes: include the beta header `managed-agents-2026-04-01`. A vault is the collection of third-party credentials that you register once for an end user and reference by ID when creating a session. Vaults are in beta on every model, so no choice of model gets you out of the header; it is required whether the agent runs on `claude-opus-5-6`, `claude-sonnet-5-6` or `claude-haiku-5-5`. Send it on each request that works with vaults, for example when you archive one:

```
POST /v1/vaults/{id}/archive
```